At what point does a GitHub repository get attached in Claude Managed Agents? It happens as the session is created. The same Go request that names the agent, the environment and the credential vaults also lists the repositories to mount. In the Anthropic Go SDK's beta API, that list is the `Resources` field of `anthropic.BetaSessionNewParams`.

```go
resources := []anthropic.BetaSessionNewParamsResourceUnion{
    {
        OfGitHubRepository: &anthropic.BetaManagedAgentsGitHubRepositoryResourceParams{
            URL:                "https://github.com/org/backend",
            MountPath:          anthropic.String("/workspace/backend"),
            AuthorizationToken: "ghp_your_github_token",
        },
    },
}

session, err := client.Beta.Sessions.New(ctx, anthropic.BetaSessionNewParams{
    Agent:         anthropic.BetaSessionNewParamsAgentUnion{OfString: anthropic.String(agent.ID)},
    EnvironmentID: environment.ID,
    VaultIDs:      []string{vault.ID},
    Resources:     resources,
})
```